**Getting dynamic workflows back after disabling them**

An agent that had dynamic workflows switched off can have them on again without its whole delegation block being cleared. Dynamic workflows are one way an agent in the Claude Managed Agents beta hands work to other agents, and with the `multiagent_20261001` type they are on by default. Any single setting in the `multiagent` block returns to its default when an update nulls it within the block. The update therefore sets `workflows` to `null`. A developer who sends that value hoping to stop workflows gets the opposite result.